**I'd assumed a running total of errors was the natural thing to chart during an incident. Will Claude draw that for a claude-tag-oncall volume graph?**

No. The charts reference in the claude-tag-oncall plugin tells Claude to plot the volume graph, its chart of the one metric an incident moved over time, as a rate and never as a raw cumulative count. The rate is either events/sec or a count per bin, meaning per fixed time bucket. When per-bin values are used, the conversion from bin to day is stated once, in the caption. For counts, the y-axis starts from 0.